A content lead at a furniture retailer already keeps her brand material in AirOps and wants to reach it while working in Claude, since her team is trying to get its articles noticed in AI search. She wonders whether the two can be connected.

AirOps is listed as a plugin in the Claude marketplace on claude.com, at claude.com/marketplace/plugins/airops. Its tagline there reads "Craft content that wins AI search". According to the listing, the plugin gives access to three things in AirOps: the user's workspaces, Brand Kits and AEO analytics. The exact line is "Access your workspaces, Brand Kits, and AEO analytics". To begin, she opens the AirOps listing and uses its "Add to Claude" link, which opens in a new tab.